**Where are Managed Agents refusals supported?**

*Quick one: Managed Agents, refused turns. Which platforms, which models, what maturity?*

Two platforms, all models, beta. Streaming refusals, where a safety classifier stops a response for a possible policy violation while it is being generated, are listed for Managed Agents on the Claude API and on Claude Platform on AWS. No model is excluded on either one.

Amazon Bedrock, Amazon Bedrock (bedrock-runtime), the two Google Cloud offerings of Claude models and Microsoft Foundry have no Managed Agents entry for this behavior; their listing covers the Messages API alone. Keep the beta label attached to the right API when you note this down, because Messages API streaming refusals are Available rather than beta.